A security analyst at a healthcare data processor keeps a home-made spreadsheet that guesses which Claude Enterprise features are safe for patient data, pieced together from colleagues' recollections.

The guesswork can be replaced by the Implementation Guide for HIPAA Entities on the Anthropic Trust Center. It lists every feature's status for the HIPAA-ready Enterprise offering: covered by the Business Associate Agreement (BAA), available but not covered, or disabled. It is the authoritative reference on that question, and it also holds the detailed implementation requirements and technical specifications. To view it, the analyst has to request access. Requests from domains that match existing customer accounts are approved automatically. The guide can also be downloaded directly during the HIPAA setup flow, which the organization's Primary Owner completes in organization settings.